**Troubleshooting: an MCP `Tool` definition does not conform to the schema**

This entry covers `Tool` objects, the definitions of callable tools, under the Model Context Protocol (MCP) 2026-07-28 schema.

**The tool takes no arguments, so `inputSchema` was left out.** `inputSchema` is one of the two required fields, together with the string `name`. The fields that can be omitted are `title`, `description`, `icons`, `outputSchema`, `annotations` and `_meta`. A parameterless tool still supplies a schema:

```json
{
  "name": "get_current_time",
  "description": "Returns the current server time",
  "inputSchema": {
    "type": "object",
    "additionalProperties": false
  }
}
```

**The root of `inputSchema` is a string, an array or has no type.** The root must declare `"type": "object"`, because tool arguments always travel as a JSON object. A tool that needs a single value declares it as a named entry under `properties`.

**The schema was written for draft-07 but does not say so.** Without an explicit `$schema`, MCP treats `inputSchema` as JSON Schema 2020-12, and the same default holds for `outputSchema`, the optional schema for the tool's output. To use draft-07 for the input, name the dialect:

```json
{
  "name": "calculate_sum",
  "description": "Add two numbers",
  "inputSchema": {
    "$schema": "http://json-schema.org/draft-07/schema#",
    "type": "object",
    "properties": {
      "a": { "type": "number" },
      "b": { "type": "number" }
    },
    "required": ["a", "b"]
  }
}
```

Deleting the `$schema` line leaves a valid definition too, but it is then read as 2020-12. The root `"type": "object"` is needed in both cases.